The latest earnings report goes first in a sales briefing because, in the view of the S&P Global plugin's tear-sheet skill, no recent event matters more for a sales meeting, and it sets the context for the rest. M&A, product launches, leadership changes and major wins follow it. The whole list is limited to 3-5 single-sentence bullets, ordered with the newest at the top and dated where a date is available. In the skill's Sales / Business Development template, this list is titled Recent News & Developments.